**Why changing `private_key_jwt` can break connector sign-ins**

A connector developer who adds `private_key_jwt` to an authorization server, or removes it, may alter the client ID that Claude presents. For customers whose identity provider issues the signed JWT used in Enterprise Managed Auth (Claude Team and Enterprise plans), sign-ins can halt until an administrator updates the ID. Warn administrators before making the switch. The cause is that the identity provider writes a client ID into the assertion, and that value must equal the one Claude sends. The field is the `client_id` claim, and its correct value belongs in the developer's setup documentation.